A friend told the solo developer of a wine-cellar inventory app that Claude Mythos 5.2 was the model to get, and now she feels shut out. Her one-person company has never gone through any Anthropic verification program.

She is right that she cannot use it. Claude Mythos 5.2 is available only to organizations verified through one of Anthropic's verification programs. She does not need that name to get the model, though, because Claude Fable 5.2 is the same model. The two share a 1M-token context window, 128K maximum output, always-on adaptive thinking (the model decides how much to think) and a base price of $8 per million input tokens and $40 per million output tokens. Claude Mythos 5.2 is Claude Fable 5.2 for verified organizations, so Claude Fable 5.2 is the model for her to evaluate.